A bookkeeping assistant for small shops posts ledger entries through a tool, and its developer fires that tool as soon as Claude's call finishes arriving in the Messages API stream. One afternoon an entry lands in the books, and a moment later the same response ends as a refusal.

Claude's safety classifiers check a response while it streams and can stop it for a possible policy violation, even after a tool call has already come through. A streamed tool call therefore doesn't prove that the response will finish.

The fix is to hold any tool that changes something until the stop reason arrives, which happens only at the end, on the `message_delta` event. If `stop_reason` is `"refusal"`, the app skips the held call, discards the partial output and removes the declined turn from the history.